A support engineer for a billing product connected an issue tracker to one customer's ongoing conversation, and it worked well. The next morning, new conversations have no tracker access, and the agent's version number has not moved. The developer suspects a lost write.

Nothing was lost. In Claude Managed Agents, the agent is a persisted, versioned object, and a session is a single interaction that references it. Changing `agent.tools` or `agent.mcp_servers` through `sessions.update()` (`client.beta.sessions.update()` in the Python SDK) is a session-local override. It creates no new agent version and does not propagate back to the agent object.

This suits a one-off need, such as giving one customer's case an extra MCP server. For a change to the stored agent itself, the developer uses the agent's own update endpoint, `POST /v1/agents/{id}`. A session created with the agent's string ID uses the agent's latest version.